**Forum answer: "I have four Azure GUIDs. Which goes where for Claude on AKS?"**

> My Azure Kubernetes Service pod uses Entra Workload Identity to call the Claude API with v2.0 tokens. I have a tenant ID, an app registration's client ID, and both a client ID and an object ID for the managed identity.

Sort them by the question each one answers.

**Who is calling?** The managed identity's client ID. The webhook injects it as `AZURE_CLIENT_ID`, and it becomes `client_id` in the request to Microsoft Entra.

**Whom is the token for?** The client ID of the app registration that stands for the Claude API audience, written `<APP_ID>`. It goes into the request's scope and into `match.audience` of the Anthropic federation rule, the record that decides which tokens may be exchanged. For the rule, copy the exact `aud` from a decoded token. Never put one of these client IDs in the other's place.

**Which identity does the rule match?** The object ID, in `match.claims.oid`.

**Which tenant?** The tenant ID, in `match.claims.tid` and in the URL of the Entra request, which is a form POST to `https://login.microsoftonline.com/<AZURE_TENANT_ID>/oauth2/v2.0/token`:

| Form field | Value |
|---|---|
| `grant_type` | `client_credentials` |
| `client_id` | value of `AZURE_CLIENT_ID` |
| `scope` | `api://<APP_ID>/.default` |
| `client_assertion_type` | `urn:ietf:params:oauth:client-assertion-type:jwt-bearer` |
| `client_assertion` | contents of the file at `AZURE_FEDERATED_TOKEN_FILE` |

Read the Entra token from `access_token` in the response.

If your workload already uses the Azure Identity client library, skip that POST. `DefaultAzureCredential` reads `AZURE_FEDERATED_TOKEN_FILE`, `AZURE_CLIENT_ID`, and `AZURE_TENANT_ID` and handles the Entra exchange. Give it the scope `api://<APP_ID>/.default`, then supply its token to the Anthropic SDK's `identity_token_provider` (the Python name).